# Text for the model, JSON for applications: tool results in the Python MCP SDK

The Model Context Protocol (MCP) lets a server offer tools, which are functions that an LLM can call with the user's approval. The Python weather server in the MCP tutorial (version 2026-07-28, Python MCP SDK 2.4.0 or higher) gives every tool result two forms. The `content` field carries text that the model reads. The `structured_content` field carries the same data as JSON that matches the tool's output schema, and applications can use it directly. An output schema tells clients what shape of data to expect.

Both forms travel in one `CallToolResult`:

```python
class Forecast(BaseModel):
    latitude: float = Field(description="Latitude the forecast is for")
    longitude: float = Field(description="Longitude the forecast is for")
    periods: list[Period] = Field(description="The forecast periods, soonest first")

# at the end of the tool, where forecast is a Forecast instance
return CallToolResult(
    content=[TextContent(type="text", text=text)],
    structured_content=forecast.model_dump(mode="json"),
)
```

Here `Period` is the model for one forecast period, and `text` is a string that the tool has formatted by hand.

The function signature describes both ends of the call:

```python
async def get_forecast(
    latitude: Annotated[float, Field(ge=-90, le=90, description="Latitude of the location")],
    longitude: Annotated[float, Field(ge=-180, le=180, description="Longitude of the location")],
) -> Annotated[CallToolResult, Forecast]:
```

On the output side, `Annotated[CallToolResult, Forecast]` tells the SDK two things: the tool assembles its own `CallToolResult`, and `Forecast` is the description of the structured content. On the input side, the `Field` constraints such as `ge=-90` are written into the tool's input schema. A call with a latitude of -120 breaks that constraint, so the SDK rejects it before the body of `get_forecast` runs.